Dashboards built and reports scheduled in plain English are two of the capabilities advertised by a financial plugin for Claude. Questions it says Claude can take include cash runway, anomalies, sales and profits, blended return on ad spend (ROAS) and the true margin of a stock keeping unit (SKU). These claims appear in the Claude marketplace listing for Finaloop.